**Q: In invoice-chase, the voice profile is what makes a reminder gentle or stern, right?**

No, firmness comes from a different file. The invoice-chase skill in Anthropic's Small Business plugin describes two separate things that shape a payment reminder, and it says both matter. The file `tone-matching.md` decides how firm the message is, working from the customer's payment history. The voice profile, a shared reference in the plugin, decides how the message sounds. A customer's record of paying on time or late therefore sets the firmness, while the profile is what makes the wording sound like the business owner whose name is on the reminder.